A Windows device needs an `.msix`, a Mac needs a `.dmg`, and an Ubuntu Linux device needs a `.deb` (beta). All six builds come from unchanging addresses that differ only in two path segments. The platform is `win32`, `darwin` or `linux`, and the architecture is `x64` or `arm64`. On macOS, `arm64` means Apple silicon and `x64` means Intel. An Intel Mac, for example, uses `https://claude.ai/api/desktop/darwin/x64/offline/latest/redirect`. These are the download URLs for the offline installer of Claude Desktop on third-party (3P).